**How to confirm that on-demand compaction will keep thinking valid**

On-demand compaction (beta `compact-2026-09-04`) summarizes the earlier part of a Claude conversation into one signed `compaction` block. A request asks for it with this field, plus the beta header:

```json
"compaction": {"type": "summarize"}
```

For harnesses that use preserved thinking, meaning they replay signed `thinking` blocks on later requests, the useful property is the append-only form, in which thinking in the turns kept after the summary stays valid. Check for that form in four steps.

1. **Check the platform.** The form exists on five: the Claude API, Claude Platform on AWS, Google Cloud Vertex AI, Microsoft Foundry and Claude in Amazon Bedrock (`bedrock-mantle`).

2. **Check the model on that platform.** Platform support does not cover every model. The Availability section at `https://platform.claude.com/docs/en/build-with-claude/compaction-thinking-blocks` names the models and platforms. When your pairing is absent, count the form as unavailable. Claude Fable 5.2, Claude Mythos 5.2 and Claude Mythos 5.1 on Amazon Bedrock are examples of unlisted pairings.

3. **Do not substitute the Models API for step 2.** Reading `capabilities.compaction` with the `compact-2026-09-04` header tells you whether the model supports on-demand compaction. It says nothing about whether kept-turn thinking survives, so a feature flag driven by that field answers a different question.

4. **Plan for a negative result.** Where the beta is not available, shortening the history has no append-only form under preserved thinking. The remaining approaches are to measure the effect of the edit and decide whether it is acceptable, or to freeze and replay.

When the checks pass, send the beta header on the compaction request and on every later request that carries the `compaction` block.